Long code migrations pile up tool output, so a refactoring agent on `claude-opus-5-6` depends on two Claude API context management features: compaction at a token threshold and tool result clearing. In one run the context kept growing past the point where the developer expected another cleanup, and she wants to know whether her settings are wrong.

They may be fine. The agent's tools have `strict: true`, which makes inputs follow a JSON Schema. When a strict call doesn't match its schema, or names a client tool that isn't in the request, the rest of that request can change: compaction at a token threshold and tool result clearing might not run again until the next request. On models later than Claude 5.5, the mismatch can come with no error, showing only as fewer tool calls than expected, so that is a sign to look for.